# The MCP Inspector v2 Threat Model

The MCP Inspector is a developer tool for working with Model Context Protocol (MCP) servers. It holds real credentials and starts real processes, so its security boundaries matter. There are five of them in Inspector v2. The older 1.x line gets security fixes only, until its end of life on January 1, 2027.

**The web backend.** The Inspector's web client is a browser app. Behind it runs a Node server that owns the MCP connections and can start stdio processes on request. The backend's API token is what separates that process-spawning ability from anything else able to reach the port.

**Secret storage.** When the operating system offers a keychain, the Inspector keeps its secrets there. When it does not, the Inspector switches to a file automatically, and that file is plaintext unless you supply a key.

**stdio servers.** A stdio server is an MCP server that the Inspector launches as a process. It runs as you, so whatever the Inspector can read, that server can usually read as well.

**The mcpdo daemon.** This is a long-lived process that holds live connections. Two things guard it: a token and same-user file permissions.

**The server under test.** The Inspector regards the server it is examining as untrusted input. Content arriving from the server is escaped, sandboxed or bounded. A server can steer some OAuth requests, and the Inspector keeps those requests away from cloud metadata services.

The third and fifth boundaries cover different things. Treating a server's messages as untrusted governs how the Inspector handles what the server sends. A stdio server is still a process running as your user, with the read access that usually follows from that.